The first-break turn is the earliest point in a Claude API conversation where the preserved-thinking check, which matches thinking blocks to their preceding context, finds a mismatch. It has two uses. The share of conversations having one is the measurement's baseline. The turn itself is what you compare against the harness code that builds requests. Log a client-side digest of the bound parts (`system`, `tools`, and `messages` up to each replayed thinking block); the request where it changed is the request after the edit.